Skill hooks are hooks defined in the YAML frontmatter of a Claude Code skill. They don't run until the skill has been invoked, either by you or by Claude. Claude Code removes them when you exit, or when you leave the conversation with a command such as `/clear` or `/resume`. To have a skill hook removed sooner than that, use the `once` hook field.